**Will every later turn also miss the cache?**

No. After the one request that rewrites a conversation at the 1-hour price, reads resume: Anthropic saw the next 1-hour request read everything all 36 times it checked on October 21, 2026. Content given the longer lifetime from the start also survived, since a system prompt cached at 1 hour since request one was read all 12 times. These results describe raising the prompt cache duration from 5 minutes to 1 hour mid-conversation on the Messages API, with Claude Opus 5.5, Claude Sonnet 5.5, Claude Haiku 5.5 and Claude Fable 5.1.